A developer who writes a skill for one agent, meaning a folder whose SKILL.md file teaches the agent a task, is not producing something bound to a single vendor. That is Anthropic's claim, made in its Oct 22, 2026 announcement of an open standard's move to the Agentic AI Foundation. The standard that Anthropic donated there is Agent Skills.